**Capping spend on every session from a deployment**

Sessions created from a Managed Agents deployment (beta, Claude API) have no spending cap unless one is requested. To enforce a ceiling, include `budget`, with `type: "limit"` and `max_list_cost`, in the `POST /v1/deployments` body, and each session receives a copy of the cap when it is created. A public list price is required for the model of the deployment's agent; without one, the request is rejected. For a multiagent roster, the whole roster is checked again whenever a firing of the deployment copies the cap, and it likewise fails closed.